**Q: I've got a Code Reviewer output style I like. For one review I want it focused on OAuth and tokens. Do I edit the style and revert it later?**

Leave the saved style alone. Keep it active via `/config` or settings, and call the Claude Agent SDK's `query()` with the `claude_code` preset (the Claude Code CLI's system prompt) plus `append`. In TypeScript:

```typescript
import { query } from "@anthropic-ai/claude-agent-sdk";

const messages = [];

for await (const message of query({
  prompt: "Review this authentication module",
  options: {
    systemPrompt: {
      type: "preset",
      preset: "claude_code",
      append: "For this review, prioritize: OAuth 2.0 compliance, token storage security, session management"
    }
  }
})) {
  messages.push(message);
}
```

The appended focus areas sit on top of the Code Reviewer persona for that one session, and the output style file stays unchanged.